Cloud DNS for GKE requires this top-level entry in the values file of the `cma-sandboxes` Helm chart for Claude Managed Agents (beta), with or without NodeLocal DNSCache:

```yaml
gke: {dns: cloudDns}
```

Autopilot clusters use Cloud DNS, so they need it. For a Standard cluster, read the **DNS provider** field on the cluster's page in the Google Cloud console. A kube-dns cluster without the cache needs no `gke` setting. To see whether a kube-dns cluster runs the cache, look for `node-local-dns` pods in the output of `kubectl -n kube-system get pods`.